Enterprise customers of the Claude API have payment options beyond the major credit cards accepted for standard accounts. They can arrange invoicing, and they can arrange other payment methods as well. All Claude API payments are in USD. For enterprise pricing options such as volume discounts, custom rate limits, dedicated support, and custom terms, the contact is sales@anthropic.com.